# Walkthrough: switching models mid-session and switching back

The TypeScript Agent SDK lets an application change the model of a session that is already running. This walkthrough uses `applyFlagSettings(settings)`, the `Query` method that alters settings without restarting the query and accepts any subset of the settings keys. It works only in streaming input mode, and the Python SDK exposes no equivalent. `setModel()` is the dedicated setter for this one key, while the general method is mainly for settings that lack a setter, such as `permissions`.

```typescript
import { query } from "@anthropic-ai/claude-agent-sdk";

const q = query({ prompt: messageStream });

// Override the model for the rest of the session
await q.applyFlagSettings({ model: "claude-opus-4-6" });

// Later: clear the override; the model resets to Claude Code's default
await q.applyFlagSettings({ model: null });
```

**Step 1: the override.** The session moves to `claude-opus-4-6`. If Claude is in the middle of a turn, the response in progress is completed by the previous model, and the next call Claude Code makes within that same turn goes to the new one. Subagents are unaffected and keep their own model. On Claude Code versions before v2.1.212, a mid-turn switch was held until the following turn.

**Step 2: the reset.** Passing `null` clears a key. Writing `model: undefined` would do nothing, because the key disappears during JSON serialization. For most keys, clearing exposes whatever the `settings` option of `query()` set at startup, and after that the lower-precedence sources. The `model` key doesn't follow that path: the session lands on Claude Code's default model even if a settings file names another one. To end up on a specific model, pass its name instead of `null`.